# Glossary: AWS KMS policy conditions that affect CMEK

An AWS KMS key policy can carry conditions that limit when its statements apply. For a customer-managed encryption key (CMEK) used with Claude, a wrong condition makes verification or attaching fail.

**`org_uuid`.** Must list your Anthropic organization ID, written as the UUID with no `org_` prefix. A wrong ID fails verification.

**`compartment_uuid`.** Identifies workspaces by compartment ID. Where the policy has this condition, it must include each workspace that the key is attached to, or verification fails.

**`compartment_uuid` for existing data.** When you replace the policy on a key that already protects data, add the statement below so that Anthropic keeps the ability to decrypt that data. Here the list is wider: it covers every workspace the key is or was attached to.

```json
{
  "Sid": "AllowAnthropicCMEKDecryptExistingData",
  "Effect": "Allow",
  "Principal": {
    "AWS": "arn:aws:iam::915198916910:role/anthropic-cmek-client-us"
  },
  "Action": "kms:Decrypt",
  "Resource": "*",
  "Condition": {
    "StringEquals": {
      "kms:EncryptionContext:anthropic:compartment_uuid": ["<COMPARTMENT_UUID>"]
    }
  }
}
```

**`aws:SourceArn` (Claude Platform on AWS).** Keep this condition. If attaching fails because the policy leaves out the workspace and the policy doesn't list workspaces, check that `aws:SourceArn` matches the workspace's ARN. If the policy does list workspaces, add the workspace to each list.

**`aws:SourceAccount` (Claude Platform on AWS).** Leave this condition out. Anthropic's calls to the key send only the source ARN, so `aws:SourceAccount` causes attaching to fail. Delete it from both service principal statements while retaining `aws:SourceArn`.